# Troubleshooting: Dreams and compliance review calls in the Anthropic TypeScript SDK

Dreams and compliance review are both beta resources, so every call here starts at `client.beta`, where `client` is the SDK client.

**The result of listing dreams doesn't match my `BetaDream` type.**
`client.beta.dreams.list({ ...params })` calls GET /v1/dreams and returns a `BetaDreamsPageCursor`. A single `BetaDream` comes from `create({ ...params })`, which posts to /v1/dreams, or from `retrieve(dreamID, { ...params })`, which reads GET /v1/dreams/{dream_id}.

**I called `archive` but meant to cancel the dream.**
These are two methods with two endpoints. `client.beta.dreams.cancel(dreamID, { ...params })` posts to /v1/dreams/{dream_id}/cancel, and `client.beta.dreams.archive(dreamID, { ...params })` posts to /v1/dreams/{dream_id}/archive. Both return a `BetaDream`, so the return type alone won't expose the mix-up.

**I can't find cases directly under `compliance`.**
There is a `review` level in between: `client.beta.compliance.review.cases`. From there, `list({ ...params })` (GET /v1/compliance/review/cases) returns a `BetaComplianceReviewCasesPageCursor`, and `retrieve(caseID, { ...params })` (GET /v1/compliance/review/cases/{case_id}) returns a `BetaComplianceReviewCase`.

**I don't know which method answers a case.**
Use `respond`, which posts to /v1/compliance/review/cases/{case_id}/respond and returns a `BetaComplianceReviewCase`:

```ts
await client.beta.compliance.review.cases.respond(caseID, { ...params });
```

**I'm confusing notices with items.**
Notices are listed and items are retrieved by ID. `client.beta.compliance.review.notices.list({ ...params })` calls GET /v1/compliance/review/notices and returns a `BetaComplianceReviewNoticesPageCursor`. `client.beta.compliance.review.items.retrieve(itemID, { ...params })` calls GET /v1/compliance/review/items/{item_id} and returns a `BetaComplianceReviewItem`.